**`apply_change`, `save_memory` and `discard_change`**

`apply_change` is the live write in merchant-mcp-server, the MCP server for the hosted merchant agent in Anthropic's anthropics/commerce-agents repository. It requires change provenance, re-checks the guardrails, and is set to `always_ask`, the Managed Agents platform's approval prompt. `save_memory` is a write whose content is validated and filtered, and it is also set to `always_ask`. The third tool, `discard_change`, is a write that needs change provenance.